Wanting a lean opening request, a developer might defer each of forty tools. The Claude API answers that request with a 400 unless it sends the `inline-tools-2026-09-15` beta header and its `messages` include a `tool_addition` block. Passing through that exception still means a full cache miss, once, when the first tool is defined by value (written out in a message). The simpler design leaves one entry in `tools` without `defer_loading: true`. A tool search tool can be that non-deferred entry.